Richard Zhang, co-founder of the AI learning company Solvely, says in Anthropic's case study that the education system faces a supply challenge. Schools spend half their budgets on teaching staff, yet personalized education stays out of reach for most students, particularly those who balance family, work, and their studies. Solvely was founded to address this gap. Zhang saw large language model (LLM) technology as the first real opportunity to provide personalized education at scale.